**Q: I found `ShowOnboardingRolePicker` among the TypeScript Agent SDK's tool types. Where do I pass my own list of roles?**

There's nowhere to pass one, because the tool takes no arguments:

```typescript
type ShowOnboardingRolePickerInput = {};
```

The client defines the role list. The tool exists for Cowork onboarding, where it renders a clickable row of chips, one way for the user to say what their role is. The user picks a role and gets a matching plugin installed.

Expect the call to wait: `ShowOnboardingRolePicker` blocks until the user responds, so it returns only after the person has acted on the picker.